A city services chatbot has a function for nearly everything: potholes, parking permits, trash pickup and park bookings. Wanting each one loaded only on demand, the developer wrote a loop that marked every entry in the tool list for later loading, the search tool included. The Claude API answered:

```text
At least one tool must have defer_loading=false
```

The setting involved is `defer_loading: true`, which declares a tool so that tool search can load it inline. The error means that every tool in the request has `defer_loading: true`. The fix is to remove `defer_loading` from at least one tool. The tool search tool itself must never be deferred, so the city's loop should skip it and apply the setting only to the service tools meant to load later.